**150, 1500 and 60 requests per minute in Asana**

A free Asana workspace allows 150/min, a paid one 1500/min, and search is held to 60/min; these limits apply per workspace + token and sit alongside a cost-based limiter. When a request is refused with `429`, `Retry-After` accompanies it. Collections are fetched by GET in pages, using a `limit` between 1 and 100 and the opaque `offset` found in `next_page`, but search has no pagination. These figures are stated by the reference of the asana-api skill in Anthropic's claude-tag-plugins repository.